A developer of an event-planning tool builds an admin form where staff enter permissions and an account name for an agent's MCP connection. Someone pastes in twenty scopes and an account label containing spaces, and he needs validation rules.

The form creates `wag` credentials for workload authorization grants, the by-request Claude Managed Agents beta in which agents call MCP servers as themselves. Two optional fields have limits to enforce.

The `scope` field lists OAuth scopes separated by spaces. It holds up to 16 values and up to 512 characters, and scopes reserved by Anthropic are excluded. The `aud_tenant` field, which names the account on the authorization server, takes up to 256 printable ASCII characters and no spaces.

Twenty scopes exceed the limit, and the spaced label is invalid, while `acme-prod` has an acceptable format. Catching mistakes early helps because changing either field later requires replacing the credential.